### Who executes what when an agent uses a tool?

**Asked:** I come from the Messages API, where my code ran the functions I defined. Does Claude Managed Agents work like that for everything?

**Answered:** Only for one of three tool sources. In Claude Managed Agents, which is in beta, an agent's tools can come from:

1. **Built-in tools**, such as `bash` or `grep`. Claude uses these autonomously within a session, and your agent configuration determines which are available.
2. **Custom tools**, which you define. This is the pattern you know: your application runs the tool separately and returns the result, and Claude continues the task with it.
3. **MCP server tools.** These reach the agent through the MCP connector, so use that instead of defining them as custom tools.